**Sealed Safety Data storage is required to create an EFS workspace**

**Sealed Safety Data storage**, the setting that directs encrypted prompts, responses and model reasoning to your bucket, must have a bucket selected before the Claude Console will create a workspace with Enterprise Frontier Safeguards (EFS, in beta on Claude Platform). When the bucket can't be selected, check whether it passed **Test setup**. Your Anthropic account team is the next stop if that check doesn't solve it, or if the Console doesn't finish creating the workspace.